Amara, a network engineer at an online retailer, is writing routing rules for the proxy in front of the company's trace collector. She needs the exact address that incoming traces will be posted to.

The `anthropic_beta_telemetry_destinations` data source in the Anthropic Terraform provider gives it through two attributes. She checks `items.traces.endpoint_url` first. It is the full URL that the API posts traces to, exactly as registered, or `null` if the telemetry destination doesn't have one.

When that value is `null`, the API posts traces to the destination's own `endpoint_url`, the base URL of its OTLP/HTTP endpoint, with `/v1/traces` appended. So there are two cases:

- `traces.endpoint_url` is set: traces go to that full URL, and the per-signal path isn't appended.
- `traces.endpoint_url` is `null`: traces go to `endpoint_url` plus `/v1/traces`.